20,000 associates training on Claude around the world is one of the headline results in claude.com's customer story about UST. The group spanned four kinds of roles: industry specialists, consultants, architects, and engineers. At the time of the story, the training was in progress, and the digital transformation company was also forming specialized teams to handle Claude deployments for its clients.